Citations accompany each answer that Claude builds from live web content, and their purpose is to let the reader verify where the information came from. They appear because Claude called a search tool to ground its reply, which it does when the topic gains from up-to-date information. The feature responsible is web search in Claude chats. It must be enabled and running on a supported model, for instance Opus 5.5, Sonnet 4.6 or Fable 5.